**If I never set a port variable, the Rivet Team Chat example from the Zoom plugin comes up on 8080. Have I got that right?**

That's correct. The getting-started pattern in the Zoom plugin, which lives in Anthropic's knowledge-work-plugins repository, passes this option to the `TeamChatClient` constructor:

```javascript
port: Number(process.env.RIVET_PORT || 8080),
```

With `RIVET_PORT` unset, the expression falls back to 8080 and the client listens there. Setting `RIVET_PORT` overrides it, and `Number(...)` turns the value into a number. Here 8080 is the fallback that the example writes into its own code.